Priya builds internal tools for a logistics company. Her team's language model assistant answers general questions well, but staff keep pasting in spreadsheet rows and command output by hand because the model cannot reach any of it on its own. She wants a standard way to connect it, and working code to learn from.

The Model Context Protocol (MCP) fits this need. MCP servers enable Large Language Models (LLMs) to securely access tools and data sources. For learning, the project maintains official reference servers that demonstrate core MCP features and show how the SDKs are used. Priya can read them in the `modelcontextprotocol/servers` repository on GitHub, run one such as Time or Fetch, and use what she sees as a model for a server of her own.